A patent-search tool still runs on Claude Sonnet 4.6. Its developer read about a setting for long-horizon agent work and wants to apply it to overnight prior-art searches without changing models.

That setting is `xhigh`, a level of the effort parameter (`output_config.effort` in the Messages API), which controls how many tokens Claude spends. Claude Sonnet 4.6 doesn't support it. Claude 4.7 and later models support both `xhigh` and `max`, the level for absolute maximum capability. Outside that group, only three models support `max`: Claude Mythos Preview, Claude Opus 4.6 and Claude Sonnet 4.6. None of those three supports `xhigh`.

The developer has two routes. Staying on `claude-sonnet-4-6` leaves `high` or `max` as the upper choices. Using `xhigh` requires moving to a 4.7 or later model, such as `claude-opus-4-7` or `claude-sonnet-5-6`.